**Once the presync export is downloaded, what does Claude actually check in it?**

The TRES Finance plugin's `tres-erp-rule-suggestions` skill sets out four checks on the presync report, the XLSX that shows how current ERP rules map transactions to accounts.

First, `no_account_matched` errors serve as direct input for finding rule gaps. Second, the distribution of values in the `COA Mapping Rule` column reveals which rules are active and how much falls to the default. Third, debits and credits per account validate that the mapping makes accounting sense. Fourth, the net balances of clearing accounts flag imbalanced clearing flows.